A person joining a Claude Team or Enterprise organization who wants to keep their earlier personal work does not need to run a data export. Provided they use one email address for both the personal account and the organization, much of that work can go straight into the organization's workspace. With different addresses the option is unavailable, and even with a match some things stay behind.